Clean, isolated state per trial is a harness requirement for Claude evals. A trial is one (case, rep) pair, a single repetition of a single test case. Each trial starts from a fresh environment with no files, rows, git history, env vars or cached results left by a previous trial. Shared state causes three problems: one case's side effects leak into another's score, an agent can read hints from an earlier run, and results become order-dependent.